A backend developer used to get a question whenever Claude Code, in Claude Desktop, ran a shell command that might look into a neighboring folder. Since mid-December the questions have stopped, and he wonders whether his company dropped its restriction.

The restriction is the managed setting `blockReadsOutsideWorkingDirectories`, and its behavior changed in Claude Desktop v19.39161.1 (2026-12-17, also covering 19.39161.0). In Auto mode on Anthropic's API, Claude Code no longer asks about shell commands that may read outside the session's folders. Auto mode's safety check decides instead.

His sessions meet both conditions of the change: they run in Auto mode, and they use Anthropic's API. The missing prompts are therefore expected. The commands are still judged, by the safety check in place of the developer.